**The port my MCP server's OAuth login uses in Claude Code belongs to a service that has to run all the time, so I can't kill it. Am I stuck?**

You can move the callback to another port. Claude Code receives the OAuth sign-in callback from a remote MCP server on a local listener, and it reports `OAuth callback port <port> is already in use` when another process holds that port. If the other program needs the port permanently, make two changes:

1. Register a different redirect URI with the MCP server.
2. Set that URI's port in Claude Code with the `MCP_OAUTH_CALLBACK_PORT` variable or `--callback-port`, whichever you use.

After both are in place, start the sign-in again, for example by selecting the server in `/mcp`.